User-defined tools account for the vast majority of tool-use traffic on the Claude API. They connect Claude to logic specific to an application, for instance a database query, an HTTP call or a file write. The developer owns each stage: writing the schema that describes the tool, running the code when Claude calls it, and returning the results. These tools are client-executed, so the operation happens in the application and not on Anthropic's servers.